**Q: Both are AWS, so I assume Claude Platform on AWS wants `user_profile_id` in the body like Bedrock does?**

That assumption doesn't hold. Amazon Bedrock reads the ID from the request body, but Claude Platform on AWS expects it in the `anthropic-user-profile-id` header. Claude Models on Google Cloud (Anthropic managed) uses the same header:

```
anthropic-user-profile-id: uprof_011CZkZCu8hGbp5mYRQgUmz9
```

With an SDK you don't build the header by hand. Pass the ID in the SDK's user profile argument, and the SDK sets the header on the request. Do this on each request that you want attributed to an end customer. On both of these platforms, no link is required first as long as your organization on that platform created the profile.